Borrowing in a low-rate currency to hold a higher-yielding one looks tempting to a strategist at a family office. Before drafting a note, she wants to know whether the pickup is worth the volatility and how the pair has behaved in the past.

The `/analyze-fx-carry` command in the LSEG Financial Analytics Plugin, a partner-built plugin in Anthropic's `anthropics/financial-services` repository, evaluates FX carry trade opportunities like this one. It draws on four inputs: spot rates, forwards, the vol (volatility) surface and historical context. Behind it is the plugin's `fx-carry-trade` skill, which covers carry mechanics, carry-to-vol ratios, and carry dynamics for both G10 and EM (emerging market) currencies. The carry-to-vol ratio speaks to her first question, and the historical context speaks to her second. She types `/analyze-fx-carry`, keeping in mind the repository's statement that nothing in it constitutes investment advice.